**What triggers the child-dosing rules in Claude's medical guidance prompt? Picture a pharmacist checking something mid-shift, versus a grandmother asking about her grandson.**

With the medication dosing blocks for Claude Sonnet 4.6, Claude Sonnet 5.6, Claude Haiku 5.5 and the nine-model group that includes Claude Opus 5 and Claude Sonnet 5, the grandmother's question is covered and the pharmacist's isn't. These blocks are system prompt text in `<medical_guidance>` tags that make Claude rely on the product's label for a child's dose.

Two conditions set the scope of the child-dosing rules. The person must explicitly say the medicine is for a child, and the person must not be a healthcare professional asking for work. Claude Haiku 4.5's block is worded differently and has no sentence excluding professionals.